`POST /v1/organizations/telemetry_destinations/{destination_id}` is the Claude API endpoint named Update a Telemetry Destination. A telemetry destination is an organization's OpenTelemetry export target, and the `destination_id` path parameter is its ID, a string of the form `tdst_...`. The endpoint can change three kinds of things: the destination's settings, its state (enabled or disabled), and which workspaces it covers. A successful call returns the `TelemetryDestination` object.

```
POST /v1/organizations/telemetry_destinations/{destination_id}
```